While trying out Claude Free, a wedding photographer types in her own business name and sees personal contact details in the reply. Her first instinct is to tell Claude in the chat to forget them, and she wonders whether there is a proper channel.

There is: she can contact Anthropic. Anthropic uses techniques that can reduce the likelihood of data from its training data being reproduced by Claude. These techniques are described as lowering the likelihood, and a person who is concerned about their personal data being included in a Claude response can raise it with Anthropic as a privacy rights request. The photographer should supply as much relevant detail as she can, including a screenshot of the reply and the prompt she typed. Anthropic considers the specific circumstances in accordance with local legal requirements.